A custom token request, one that you write to replace the request built into an authentication library, changes what the library verifies in Sign in with Claude (beta). The library might then skip two stages of the flow: Step 2, where `state` and `iss` on the callback are checked, and Step 4, where the ID token is validated, including its signature. NextAuth.js v4 behaves this way. When your library drops these stages, your own code has to check the callback values and validate the ID token.